Writing two domains separated by a comma, or a whole address like `dev@example.com`, will keep a Claude apps gateway (v2.1.232 or later) from booting when it appears in a policy's domain matcher. The gateway is lenient in only two ways: surrounding whitespace gets trimmed and one `@` at the front gets stripped. After that cleanup, any remaining `@`, whitespace, or comma is fatal. The field under this rule is `email_domain` in the policy's `match` block, and the form it expects is a single plain domain like `example.com`.